Mid-conversation model switching on the Claude API means sending later turns of one conversation to a different Claude model than the earlier turns. It has two costs. The prompt cache starts over, and for many pairs of models (not every pair) the thinking that the earlier model produced is dropped. When the goal is to match easy and hard turns inside a conversation, change effort, the setting for how many tokens the model spends, and leave the model as it is.